An engineering lead at a manufacturing firm runs a maintenance-manual assistant, with all traffic mixed together and no one assigned to vendor alerts. He wants to know what to fix before signing up for Enterprise Frontier Safeguards (EFS), a beta offering on Claude Platform.

Ahead of accepting the terms, the Verification Portal (portal.anthropic.com) can ask the company to confirm these commitments:

* Answer Anthropic's alerts within 48 hours, and report back within 7 days.
* Use multi-factor authentication that is phishing-resistant.
* For **Internal use**, where only the company's team uses Claude, split traffic with workspaces within 2 weeks.
* For **Customer use**, where outsiders use the product, split traffic with user profiles before serving customers.

His staff-only assistant falls under the 2-week workspace deadline. The Anthropic account team or support can clarify what a requirement covers before he accepts.